**I'm new to the Zoom Meeting SDK. What keys and IDs do I need in hand before my Windows app can get into a meeting?**

The Meeting SDK Windows preflight runbook in the Zoom plugin for Claude lists three groups of required credentials. The first is the Meeting SDK app credentials, which are the Client ID and Secret. The second is a Meeting SDK signature/JWT generated by your backend. The third is the meeting identifiers, namely `meetingNumber` and the password, along with a ZAK, a credential used for host start flows, when one is needed. Confirming these is step 2 of the runbook, right after confirming that the project is a Meeting SDK embed for Windows.